`building-a-full-application` is a skill in the Pigment plugin, a listing in the Claude marketplace for business data analysis and planning models. It is classed as a planning skill. Two conditions call for it: building a complete Pigment application from scratch, or handling a request that spans multiple modeling phases.